When an exam closes, a coding bootcamp's grader has 450 submissions and opens a Claude Managed Agents session for each, while a status board keeps retrieving sessions to show progress. The instructor-developer needs numbers for a throttle.

Managed Agents (beta) sets two request-per-minute (RPM) limits for Agents, Sessions and Vaults, both per organization:

| Operations on Agents, Sessions, Vaults | RPM |
|---|---|
| Create | 300 |
| All others | 600 |

No maximum-concurrent limit is listed for either group. Sending 450 `client.beta.sessions.create` calls (Python or TypeScript SDK) inside one minute exceeds 300, so the grader should spread them over at least two minutes. The board's `client.beta.sessions.retrieve` calls count toward the 600. Other apps in the same organization draw on the same limits, and exceeding one returns `429` with a `rate_limit_error`. Environments have their own, lower limit of 60 RPM.